**How should I read the row with an empty profile ID when I break Claude usage down by customer?**

In a report from the Usage and Cost Analytics API (in beta) called with `group_by[]=user_profile_id`, each end customer's user profile with usage gets a row. The `null` row covers usage that named no profile. Two cautions apply.

First, that row also counts usage that isn't a request, such as code execution container time. Group by `product` as well and ignore rows whose `product` is `null`.

Second, if `null` is the only row, the report might be leaving out your user profiles. Check another way: count in your own logs, test each code path with a malformed ID, spot-check the Console's Logs page, or ask your account team.